Issuing client invoices and credit notes and tracking them, reviewing pending supplier invoices, and managing the clients, products, and quotes in a Qonto business account are tasks that Claude can carry out for a Qonto user. The condition is that the account has been connected to Claude through Qonto MCP, which the Qonto plugin in the Claude marketplace provides.